**My app image has no Python, so I spun up a debug container to fetch an Idira SWA token and got nothing back. How else can I see the claims I'm sending to the Claude API?**

Idira Secure Workload Access (SWA) withholds the JWT-SVID, its short-lived identity token, from any debug container or host shell that your node group's policy doesn't match. That may be why your fetch returned nothing.

When Python isn't an option where the workload runs, skip local decoding. Have the workload make a test call to the Claude API, then open the **Authentication events** tab in the Claude Console, which lists Workload Identity Federation exchanges, and read the claims there.